**My proxy injects credentials fine for Claude API calls. I set `HTTP_PROXY` so it would do the same for GitHub, and it can't. Shouldn't they work the same way?**

They don't. With Claude Code or the Agent SDK, `ANTHROPIC_BASE_URL` sends Claude API calls to your proxy in a form it can read and change in plaintext:

```bash
export ANTHROPIC_BASE_URL="http://localhost:8080"
```

Traffic to other HTTPS services, such as GitHub, npm registries or internal APIs, is often encrypted end-to-end. Routing it with `HTTP_PROXY` gets it to the proxy, but all the proxy sees is an opaque TLS tunnel, so there is nothing it can add credentials to. For those services, use a custom tool or MCP server that authenticates outside the agent's boundary, or a TLS-terminating proxy.